**Verification decides which 5.2 model an organization can call**

Being verified by Anthropic, for instance through the Cyber Verification Program, is what makes an organization eligible for the restricted counterpart of Claude Fable 5.2. That counterpart is Claude Mythos 5.2 (`claude-mythos-5-2`). A team whose requests currently name `claude-mythos-5` should treat access as a question to settle up front: confirm that the organization can use Claude Mythos 5.2, and leave every model ID in the code untouched until that confirmation is in hand.